# Worked example: one customer call, handled by Claude Tag

A project team used to have someone write up each customer call and copy the action items into the tracker by hand. The team connected its tracker to the project channel where the call recorder posts transcripts, turned on Respond automatically (proactive replies) for that channel, and gave Claude Tag the job in one message. Such a message is a standing responsibility: it is sent once, and from then on Claude reads each new transcript and responds in the thread of the post that carries it.

**The transcript arrives.** The recorder's post includes @Claude. Claude replies in the thread with the call's decisions and action items, files the tickets, and publishes the notes as a page. In Claude Academy's version of this scenario, the tickets appeared under Claude's name and the customer was sent nothing.

**An owner gets fixed.** Sam, who was on the call, spots a mistake and replies under the notes:

> The data export item belongs to Priya, not me.

A plain reply like this is all it takes, and anyone in the thread could have written it. Claude changes the ticket and brings the notes page into line with it.

**A new task comes up.** Further down the thread, a teammate says that the onboarding checklist needs updating and that Lee will do it. The task has a named owner, so Sam asks:

> @Claude, file that as a ticket for Lee.

Claude files it and posts the link to the ticket in the same thread.